**Step two of handling `schema_enforcement_failed`: send it again**

`schema_enforcement_failed`, which Claude models later than Claude 5.5 can return when structured output misses its JSON schema, doesn't mean that the request was malformed. The request is valid and can succeed. Once you have discarded the failed response, issue the request again from your own code. If you use a message thread, put the resend in a new create request. Keep in mind that server tools might have run during the first attempt, and the second attempt can run them again.